**Q: I'm a bit nervous about letting an agent loose on my code. I heard Claude Code has a way to see what it intends to do before it starts. Is that true?**

It is true, and the feature is called plan mode. Plan mode in Claude Code lets you review Claude's strategy before it executes. Anthropic teaches this practice in its "Claude Code: Foundations" webinar, a one-hour introduction for newcomers. There it appears in the material on giving Claude Code a first task, alongside installing the CLI, pointing the tool at a real repo, and running the agentic loop (read, plan, act, observe) on a live bug.